**One token count, three possible explanations**

The value of `response.usage.output_tokens` says how much was generated but not why generation stopped. After the Python call below to the Claude Messages API, `stop_reason` supplies the explanation: `model_context_window_exceeded` means the context limit was reached, `max_tokens` means exactly the requested amount came back, and anything else is reported as natural completion.

```python
response = client.beta.messages.create(
    model="claude-opus-5-6",
    messages=[{"role": "user", "content": prompt}],
    max_tokens=20000,
)
```

Going beyond roughly 21k would force streaming in the Anthropic Python SDK, hence 20000. The sample function that wraps this call and reports all three cases is `get_max_possible_tokens(client, prompt)`.